# Troubleshooting Claude API streaming responses

These entries follow the Claude documentation as used in the Claude Cookbook guide "Retrieval augmented generation" (July 2, 2024). Streaming means that the Claude API delivers a response as a series of events, and a delta is an incremental update to a content block, one of the pieces that make up the response.

**Symptom: the stream delivers an `overloaded_error` event.**
This event can be sent during periods of high usage. It is the streaming counterpart of HTTP 529, the error code for the same condition in a non-streaming context. A client that looks only for a 529 code should also handle the event.

**Symptom: text ends up in the wrong part of the assembled response.**
Check whether the client reads the `index` field. That field says which content block a text delta applies to. Keep track of content per block and use `index` to update the matching one.

**Symptom: the handler breaks on a delta that is not text.**
A `content_block_delta` event does not always carry text. The documentation of that time listed two delta types for it, `text_delta` and `input_json_delta`. A handler written as if every delta were a `text_delta` covers only one of them.

**Symptom: time to first token looks good, but full responses are still slow.**
Time to first token (TTFT) measures only how long it takes to generate the first token of a response. It is one component of overall latency, so a low TTFT does not describe the time needed for the whole answer. Report TTFT and overall latency as separate numbers.